Measuring whether a Claude-powered coding agent truly finishes its tasks might be too costly to repeat after each prompt edit. A cheaper stand-in behavior can be scored during the rounds, on two conditions. Its use is disclosed before iteration starts, and the final winner gets one run on the real eval. `/claude-api hillclimb` calls the stand-in a behavioral proxy, and outside this cost exception it expects the eval to score the actual outcome.